**Before and during Anthropic's check of an MCP connector listing**

An email to a submission's primary contact is how a reviewer asks for something while Anthropic examines an MCP connector for the Claude directory. During that time the next action is Anthropic's, and the developer portal shows **In review**. A listing that hasn't been sent in is waiting on its developer instead. It may hold a note from Anthropic when it was returned and then saved again, and its status is **Draft**.